**Batching swaps every few turns to keep the code simple: fine?**

*Experienced with the Claude API. I'd like to check for a finished background summary only every fifth turn.*

Check every turn instead. With background compaction (beta `compact-2026-09-04`), the swapped history belongs on the very first request after the compaction block arrives; that keeps valid the thinking generated while the summary was being written. The test is cheap. In Python, run it at the top of each turn, before sending that turn's request:

```python
if pending is not None and pending.done():
    summary = pending.result()
    if summary.stop_reason == "compaction":
        history[:sent] = [{"role": "assistant", "content": summary.content}]
    pending = None
```

Here `pending` is the compaction future and `sent` is the number of messages it held.